**Why a review notice may be missing from a Claude API listing**

If an API key can't read even one of the cases in a notice's `case_ids`, that notice is left out of the response to `GET /v1/compliance/review/notices`. The request otherwise returns the notices that Anthropic has addressed to organizations within the key's reach, with the newest first by default. A single notice is fetched with `GET /v1/compliance/review/notices/{notice_id}`. The Claude API's beta reference names these endpoints List Review Notices and Get Review Notice.